**My MCP credential came back "invalid". Should I retry?**

*I validated a user's MCP OAuth credential in my Claude API vault with the beta `mcp_oauth_validate` endpoint and got `"status": "invalid"`. I figured the server was down for a moment and I should just loop until it passes.*

`"invalid"` does not describe an unreachable server; a network error would be an example of `"unknown"`. It has two possible causes: the probe reached the MCP server and the server rejected the credential, or the credential has no access token stored. If a token refresh was tried along the way, it didn't recover the credential either. The usual fix is for the end user to authorize again, so direct your effort there instead of into a retry loop.